**Sandbox-excluded commands in Claude Code 2.1.309**

Commands that Claude Code's settings exclude from the sandbox were given a new check in version 2.1.309. While the sandbox is enabled but cannot run, such commands ask before writing to the sandbox's write-list paths. The unsandboxed fallback is refused in that situation.